**Decision guide: which follow-up fits after Claude builds a financial model**

Once Claude has produced an investment model, the conversation can continue. The right next request depends on what is still missing.

**The committee needs a written recommendation.** Ask for an investment committee (IC) memo. Claude turns the model's numbers and analysis into a narrative covering returns, risks and why the deal makes sense. Point it to the firm's standard template and list the sections, for example Deal Overview, Investment Thesis, Returns Summary, Key Risks and Recommendation.

**The growth forecast looks optimistic.** Ask Claude to look up how similar companies actually grew at the same stage, drawing on your portfolio or on public comparables (comps). For a company at $50M in annual recurring revenue (ARR), request year-over-year growth rates for companies that started at that level. Claude reports whether the forecast is reasonable or too optimistic.

**The exit multiple needs evidence from real deals.** Use Claude's Research feature, which finds current transaction data across multiple sources. Expect it to take a few minutes; in return it delivers a thorough report with verified citations. If financial data connectors are enabled, Claude can also cross-reference your internal knowledge with external market data.

**Public multiples have moved since the model was built.** With S&P Capital IQ or Daloopa connected, one instruction refreshes the comparable company multiples with no manual updating:

```text
Pull latest healthcare SaaS comps and update the valuation sheet.
```

The last two options answer different questions. A comps refresh shows where public companies trade now, while the Research request asks what multiples recent exit transactions actually achieved.